**Left-out responses in async tool conversations: what the last message keeps**

A left-out response is one that your application omits from `messages` on the Claude Messages API, such as an empty reply. With async tools, a call's new result then goes into the `user` message you sent last, and that message's other blocks aren't touched. An answer to the wait tool, which Claude calls to pause for a result, remains because it records how that wait ended.

If job 12's first running result drew an empty response and the job then finished, the message becomes:

```json
{
  "role": "user",
  "content": [
    { "type": "tool_result", "tool_use_id": "toolu_01", "content": "Job 12: 227 passed, 1 failed: test_login" }
  ]
}
```